A ferry operator's back-office agent clicks through a booking website on screen to update sailing times. After its developer pointed the Claude API requests at Claude Fable 5.2, each one came back with a 400 error, and the tool definition still named this version:

```
computer_20251124
```

That earlier computer use tool was the cause. As the November 9, 2026 release notes reported, on Claude Fable 5.2 and Claude Mythos 5.2 it returned a 400 error everywhere except Amazon Bedrock. The fix Anthropic gave was to move to the computer use toolset. A colleague's report that the same definition runs on Amazon Bedrock doesn't contradict this, since Bedrock was the only platform without the error. The change was among four from Claude Fable 5.1 that could break code.